Having no Anthropic organization yet doesn't shut a company out of linking its AWS account, Google Cloud project, or Azure subscription. Linking happens in Anthropic's Verification Portal, and an account there can be created at no cost. For a company in this position, the option to choose is **Company or organization**.